**Q: Eon plugin for Claude: which host does it connect to?**

It connects to `mcp.eon.io`. The Eon plugin in the Claude marketplace includes one connector, also named Eon, and the listing gives that address as its destination. The plugin as a whole is described as the Eon MCP server, which exposes the Eon AI agent tools and skills for multi-cloud backup, recovery, inventory, and onboarding. Alongside the connector, the package ships skills such as `aws-onboarding` and `backup-policy-creation`, which guide users through specific tasks on the Eon platform.